Wanting every Slack channel to run Claude on company machines, Juma Kovacs created a catch-all rule with the pattern `*` and found he couldn't choose an environment for it.

A Claude Tag channel rule, which matches channels by name, accepts an environment only when its requirements are met. The pattern must contain at least one character that isn't a wildcard, so `*` alone fails. The environment must be self-hosted, and it must be open to every member of the Claude organization, which excludes one limited to some members. The rule also needs at least one bundle.

Juma's goal has a better home. To cover every channel that no rule or setting of its own covers, an administrator sets the environment on the workspace or on the **Slack** page, the scope that spans all connected workspaces.